**A first beta header mid-conversation**

A beta header sent for the first time mid-conversation, as a first per-message effort change may require, did not break the prompt cache in Anthropic's Claude Messages API test of October 21, 2026. The request read everything previously cached, all 54 times. A system message sent with no beta header did likewise, all 15 times. Conversations of 5,000 tokens ran on Claude Fable 5.1, Claude Opus 5.5, Claude Sonnet 5.5 and Claude Haiku 5.5; conversations of 100,000 tokens ran on all but Claude Fable 5.1. All used one-word replies.